Three vendors are pitching AI tools that write code and open pull requests, and a procurement manager has to run the same interview with each. Anthropic's "The enterprise guide to securing coding agents," dated November 23, 2026, supplies six questions that leaders can ask to verify that a coding agent is enterprise ready:

1. Does the model refuse when it should?
2. Are actions automatically inspected outside the model before they run?
3. Is blast radius bounded by the environment?
4. Can policy be locked centrally?
5. Is the code the agent writes secure?
6. Can you reconstruct an incident?

Blast radius here concerns how severe an incident can become. The guide pairs every question with a reason to care, a good answer and a weak answer, so the manager can compare each vendor's replies against those examples.